The latest attestation is what Anthropic stores for a security control on the Security posture page in claude.ai. It has two parts: fields, such as the value and when it was made, and a comment, which is the written answer saved with it. When a person attests to that control again and the save is not refused, the earlier fields are replaced. The comment has three possible outcomes in that case: it is kept, replaced, or deleted.